**Supported JSON Schema features** are defined by the schema rules for structured outputs, the Claude Platform feature that makes Claude's response conform to a JSON schema sent with the request. A feature outside the supported set makes the request fail with a 400 error, so it has to be taken out first. Keywords that do not belong to JSON Schema, such as OpenAPI's `nullable`, also need to be removed. This object, sent as the `schema` value in `output_config.format`, shows an accepted shape:

```json
{
  "type": "object",
  "properties": {
    "plan_interest": {"type": "string"},
    "demo_requested": {"type": "boolean"}
  },
  "required": ["plan_interest", "demo_requested"],
  "additionalProperties": false
}
```